A freelance developer maintains a webinar client's Zoom diagnostic page and serves its runtime files from the client's own servers. She is about to upgrade the SDK package and wonders whether those hosted files can stay as they are.

They need attention too. For Zoom's Probe SDK, the probe-sdk skill reference in the partner-built Zoom plugin for Claude (GitHub repository anthropics/knowledge-work-plugins) advises: "Keep optional URLs/versioning aligned with package version to avoid JS/WASM mismatch." JS is the probe's runtime JavaScript, and WASM is WebAssembly, which has its own runtime loader.

The optional URLs in her `.env` file are `PROBE_JS_URL` for the runtime JS and `PROBE_WASM_URL` for the WASM loader. As part of the upgrade, she checks that both point to files matching the new package version. Leaving the two keys empty would use the defaults instead.